**Q: Code reviewer here. How do I get at what's inside a specific version of a plugin in our Claude Enterprise org, not just its metadata?**

Use the `content` endpoint of the Plugins API, which downloads a version's files:

```
GET /v1/organizations/plugins/{plugin_id}/versions/{version}/content
```

If you don't yet know which version you want, two neighboring endpoints help. `GET /v1/organizations/plugins/{plugin_id}/versions` returns the plugin's version history, and `GET /v1/organizations/plugins/{plugin_id}/versions/{version}` looks up one version. A typical review lists the history, picks a version, and then fetches its content.

All three are `GET` requests, so an Enterprise Admin API key with the `read:plugins` scope covers the whole review, archive download included.